**Troubleshooting: checking a hand-built tool loop on the Claude Messages API**

*Situation.* Your code calls the Messages API with a tool, Claude calls it, and you suspect that the follow-up request is wrong. Print the raw JSON bodies of both requests and both responses. Reading them is the way to debug what your code really sends, and it is also what you need when you call the API without an SDK.

*Check 1: was the thinking block dropped?* A response that calls a tool can hold a `thinking` block ahead of the `tool_use` block (the block that describes the call). In one `claude-opus-5-6` response it looked like this:

```json
{ "type": "thinking", "thinking": "", "signature": "EosnCkYICxIMMb3L" }
```

The text is empty and only the signature has a value, so code that filters out empty blocks can remove it by accident. During tool use the block still has to go back, inside the `assistant` message, together with the `tool_use` block.

*Check 2: do the IDs agree?* Compare the `id` on the `tool_use` block with the `tool_use_id` on your `tool_result` block. The second must repeat the first exactly.

*Check 3: which role carries the result?* The tool's output belongs in a `user` message:

```json
{
  "role": "user",
  "content": [
    {
      "type": "tool_result",
      "tool_use_id": "toolu_01T1x1fJ34qAmk2tNTrN7Up6",
      "content": "Morning fog, then sun. High of 64°F, wind 15 mph."
    }
  ]
}
```

If your log shows the `tool_result` block inside the `assistant` message, move it to a separate `user` message that follows.